**Q: How do I cap what my developers can spend on Claude Code? We have one group on an Enterprise plan and another on Google Cloud.**

Claude Code's spend controls are spend limits and rate limits, and where you set them depends on the provider:

- **Claude for Teams or Enterprise:** Organization settings at claude.ai/admin-settings/usage.
- **Claude Console:** organization limits and workspace limits.
- **Third-party clouds:** the cloud's own budget controls, or a Claude apps gateway with per-user spend limits.

For your setup, configure the Enterprise group in Organization settings. For the group on Google Cloud's Agent Platform, use Google Cloud's budget controls, or route developers through a self-hosted Claude apps gateway and set per-user spend limits there. Sessions that go through a gateway aren't eligible for Claude Code's HIPAA configuration.